# Questions about running custom tools across Claude models and platforms

**Does a custom tool depend on the model?**
No. A tool that you define yourself can be used with every Claude model.

**Does every `tool_choice` setting work everywhere too?**
It does not. In the Messages API, `tool_choice` controls whether a tool must be called. Its `auto` type is accepted by all Claude models and permits thinking or an explanation before the call. The forcing types, `any` and `tool`, return a 400 error on Claude Opus 5.6 and 5.5, Claude Sonnet 5.6 and 5.5, Claude Fable 5.2 and 5.1, and Claude Mythos 5.2 and 5.1. Every alternative to forcing begins from `auto`.

**Which platforms offer custom tools in both the Messages API and Managed Agents?**
Four do: the Claude API, Claude Platform on AWS, Amazon Bedrock, and Claude Models on Google Cloud (Anthropic managed).

**Which list the Messages API alone?**
Microsoft Foundry, Claude Models on Google Cloud (Google managed), and Amazon Bedrock (bedrock-runtime) list custom tools only for the Messages API.

**What changes when a tool moves from the Messages API to Managed Agents?**
The declaration and the exchange both change. The tool leaves the request's `tools` parameter and is declared on the agent as `type` `"custom"`. Code that searched responses for `tool_use` blocks handles `agent.custom_tool_use` events. Code that sent `tool_result` blocks in the next request replies to each allowed call with a `user.custom_tool_result` event.

**Our service runs on both the Claude API and Microsoft Foundry. Which product covers both?**
The Messages API is the one listed for custom tools on both platforms.